**Q: Backlog and geographic mix are the consumer-sector additions in Anthropic's comps skill, aren't they?**

Those belong to industrials. In the comps-analysis skill from Anthropic's financial-services repository, an industrials comparable company analysis adds backlog, order book trends and geographic mix, and it emphasizes ROIC (return on invested capital), asset turnover (revenue divided by assets) and cyclical adjustments. The consumer modifications are a different set: the skill says to add same-store sales, customer acquisition cost and brand value, and to emphasize revenue growth, gross margins and inventory turns.